After registering an end customer on the Claude API with no user-profiles beta header, a platform can read several kinds of information from one reply. Identity comes in `id`, `type`, `name` and `access_type`, and timing in `created_at` and `updated_at`. Platform-supplied data returns in `external_user_details` and `metadata`. Enforcement appears in `enforcement_actions` and `enforcement_status`, attestations in `policy_attestations`, and program standing in `programs`. These twelve fields form Anthropic's example response for the beta Create User Profile endpoint. Requests under `user-profiles-2026-09-04` or an earlier beta header get neither `programs` nor `enforcement_status`.